A `web_fetch` call has an output side and a website side. On the output side, the web fetch tool returns the webpage or PDF content that Claude retrieved to the caller in the API response, in a `web_fetch_tool_result` block. On the website side, the publisher of the fetched page might retain request data such as fetched URLs and request metadata. Any such retention follows that publisher's own policies. These terms apply to `/v1/messages` requests that use the tool.